**Q: I've seen the progression tool used for math standards. I assume the differentiation skill pulls social studies prerequisites the same way?**

It does not. The Learning Commons Knowledge Graph tool `find_standards_progression_from_standard` returns no data for social studies standards, according to Anthropic's `k12-lesson-differentiation` skill, which therefore tells Claude not to call it for that subject. Mathematics is different: there the skill does issue progression calls in both directions.

A social studies lesson still gets a prerequisite standard (what comes before) and a forward standard (what comes after). Claude is instructed to source both from its knowledge of the state's vertical alignment, meaning how standards line up from grade to grade. The example that the skill gives is adjacent-grade standards in the same strand.